**Q: I assumed any LangChain agent should be a ReAct agent. Is that what I should use for a RAG agent on Claude?**

The Claude Cookbook tutorial "Claude RAG agents with LangChain v1" takes a different route. That Python example, published March 14, 2024 and pinned to `langchain==0.1.11` and `langchain-anthropic==0.1.4`, builds its retrieval-augmented generation (RAG) agent as a LangChain XML agent, one in which tool calls are written as XML tags.

The tutorial gives two reasons. The XML agent is built primarily to support Anthropic models, and the format produced by typical ReAct agents, which is very different, is not as well supported by Anthropic models. The example runs on `claude-opus-5-5`, with Voyage AI providing embeddings and Pinecone handling retrieval.